**`_dump_str` and control characters in toml 0.10.2**

`_dump_str` in Python's toml 0.10.2 mishandles control characters in two ways, according to the run1-toml difference report in Anthropic's code-migration-kit-with-claude-code, which verified them by executing the original.

```
_dump_str('a\x01b')  →  "ax01b"
_dump_str('\x01')    →  IndexError
```

An embedded control character yields malformed TOML, because the escape backslash is dropped. A string that starts with a control character crashes the function with IndexError. The crash was verified for four inputs: `'\x01'`, `'\x1b[31m'`, `'\x00'` and `'\x7f'`.